**Does the number of agents matter? Our solo Claude Fable 5.2 agent runs smoothly, but the five-agent version keeps pausing for sign-off.**

It can. In early testing, Anthropic saw unnecessary approval requests from Claude Fable 5.2 mostly when several agents worked together. The cause is cautious instructions that carry over from past sessions through memory, notes, and instruction files. They build up over time, and Claude Fable 5.2 follows them closely, so it asks for approvals that the work doesn't need. Read what each of your agents loads into its context and remove the outdated rules. Make those edits in new conversations, because resuming a stored conversation after changing `system` or an earlier message can return a 400 error. Risky or irreversible actions should still go through your own confirmation step.